A Terraform configuration sometimes needs the identifiers that Slack itself uses for a Claude Tag channel, which differ from the channel's `slch_` identifier. Slack's channel identifiers begin with `C` or `G`, as in `C0456EFGH`, and its workspace identifiers begin with `T`, as in `T0123ABCD`. The Anthropic Terraform provider, in public beta, returns them as `channel_id` and `workspace_id` inside the read-only `slack` block of the `anthropic_beta_claude_tag_slack_channel` data source.

```text
slack.channel_id    (String)  starts with C or G
slack.workspace_id  (String)  starts with T
```